A spreadsheet tracks who has access to what at a summer-camp registration company, and one developer updates it by clicking through the Claude Console (platform.claude.com) and copying names across. It falls out of date within days.

The Admin API on Claude Platform lets code do this work instead. It manages organization members and their roles, invites, workspaces and their members, and API keys. Typical jobs are automating onboarding and offboarding, managing workspace access and auditing API keys, which covers what the spreadsheet was approximating.

The developer authenticates with a Console Admin API key, an `org:admin` access token, or an organization-scoped personal or service account key, then uses `client.organization` in the Python SDK or `ant organization` in the `ant` CLI. The API serves both Claude Console and Claude Enterprise organizations, but most of the Admin API overview applies only to Console organizations.